**Code review question. We stream replies through Anthropic's SDK message thread helper. What should I check that the helper doesn't cover?**

Look for two things. First, every streamed turn must be read to its end or closed, because that is what frees the message thread (the beta, server-held conversation) for the following turn. Check early returns and exception paths for streams left open.

Second, there must be recovery code for a stream that drops. The helper won't retry it. To re-send the interrupted turn, call the send method with no messages; in Python:

```python
reply = thread.send()
```

Here `thread` is the object returned by `client.beta.messages.thread(...)`. Both duties apply in each SDK that has the helper, using that language's send method.